Fallback credit bills the already cached part of a conversation at the cache read price when a refused Claude request is retried on another model. How it is redeemed depends on who writes the retry. If you write it yourself, include the token from the refusal with the retry request. With server-side fallback or client-side fallback on Claude Platform, the credit is applied for you.